Picking `claude-opus-4-8` by name as the model that takes over after a refusal, instead of relying on the API's recommended fallback, is possible on the Claude API and on Claude Models on Google Cloud (Anthropic managed). No other platform is documented for it. In the Anthropic C# SDK the beta messages call looks like this:

```csharp
Betas = ["server-side-fallback-2026-07-01"],
Fallbacks = new([new("claude-opus-4-8")]),
```

This is the array form of server-side refusal fallbacks. The outer `new(...)` is required, because the compiler rejects a bare `[...]` for that request property.